**`BetaGoogleManagedCMEKControl` and its params**

`BetaGoogleManagedCMEKControl` is the customer-managed encryption key (CMEK) control in the Claude API's beta Google-managed data controls. It takes one of two forms, discriminated by `type`. A companion type, `BetaGoogleManagedCMEKControlParams`, describes how to set the `cmek` control and is also discriminated by `type`:

```
BetaGoogleManagedCMEKControl = BetaGoogleManagedCMEKDisabled or BetaGoogleManagedCMEKEnabled

BetaGoogleManagedCMEKControlParams = BetaGoogleManagedCMEKDisabledParams or BetaGoogleManagedCMEKEnabledParams
```